**Why a PowerPoint result has "bash" in its type name**

Someone parsing a Claude Messages API response after using the PowerPoint Agent Skill will find the presentation under type names that begin with `bash_`. The reason is the execution path. A Skill's code is run by the code execution tool, and that tool uses its Bash sub-tool to do it, so created files are reported as Bash results. With current code execution tool versions, the outer block has the type `bash_code_execution_tool_result`, and the generated files within it are `bash_code_execution_output` items.